**Code review: vault inventory script for Claude Platform on AWS**

The script under review calls the beta List Vaults endpoint (`GET /v1/vaults`) with curl to build an inventory of vaults, archived ones included.

```bash
curl https://aws-external-anthropic.$AWS_REGION.api.aws/v1/vaults \
    -H 'anthropic-version: 2026-10-21' \
    -H 'anthropic-beta: managed-agents-2026-04-01' \
    --aws-sigv4 "aws:amz:$AWS_REGION:aws-external-anthropic" \
    --user "$AWS_ACCESS_KEY_ID:$AWS_SECRET_ACCESS_KEY" \
    -H "x-amz-security-token: $AWS_SESSION_TOKEN" \
    -H "anthropic-workspace-id: $ANTHROPIC_AWS_WORKSPACE_ID"
```

**Authentication: approved.** On Claude Platform on AWS the request is SigV4-signed. The `--aws-sigv4` option names the region and `aws-external-anthropic`, `--user` supplies the access key ID and secret access key, and the session token travels in `x-amz-security-token`. The host also contains the region.

**Headers: approved.** The script sends all three headers that List Vaults lists as optional. `anthropic-version` and `anthropic-workspace-id` are strings, and `anthropic-beta` is an array of AnthropicBeta values, here holding the single value `managed-agents-2026-04-01`.

**Archived vaults: change requested.** The goal is to include archived vaults, yet the URL has no query string. List Vaults omits archived vaults by default because `include_archived` defaults to `false`. Change the first line to:

```bash
curl "https://aws-external-anthropic.$AWS_REGION.api.aws/v1/vaults?include_archived=true" \
```

**Page size: change requested.** No `limit` is set, so one response carries at most 20 vaults. The inventory has to follow the response's `next_page` token by passing it as `page` until the token is null, when no more results remain.